**Q: I want CI results to show up in my running Claude Code session. A coworker suggested cross-session messaging. Is that the right feature?**

Use Channels for that. Channels is the Claude Code feature that pushes external events, such as CI results or chat messages, into a session.

Cross-session messaging does a different job: it delivers a piece of text that Claude in one Claude Code session writes to another of your sessions. It fits when the information comes from a session, for example when a test run or migration in one session reports back to the session you're watching. You might type:

```text
Ask the session running in my other terminal whether the migration finished
```

Claude then finds the target with `ListAgents` and sends with `SendMessage`.